**Q: I already keep tmux's `allow-passthrough` at `all`. Do I have to change it to see pictures from a Claude Code mod, and is that the only option that matters?**

It depends on the terminal that tmux runs in, and there is a second option. For a mod's `Image` element to draw inside tmux, both `focus-events` and `allow-passthrough` must be `on`. The value `all` is accepted for `allow-passthrough` only inside kitty or Ghostty, so you can leave it alone there. Inside iTerm2, set it to `on`. Either way, make sure `focus-events` is `on` as well.

These options sit alongside the other tmux requirements, such as tmux 3.3 or later and Claude Code v2.1.310 or later. If a requirement is missed, you see the image's dimmed `alt` text.